"You are near your limit" is all that Hana's writing assistant tells its users, and they keep asking which limit it means. She would like the notice to name the window in question.

The Python Agent SDK reports the window in `RateLimitInfo.rate_limit_type`. `RateLimitInfo` is the rate limit state inside a `RateLimitEvent`, the message emitted when the status changes. The field says which rate limit window applies, and its type is defined as follows:

```python
RateLimitType = Literal[
    "five_hour", "seven_day", "seven_day_opus", "seven_day_sonnet", "overage"
]
```

The field is optional and defaults to `None`, so Hana's code needs a fallback:

```python
def notice(info):  # info is a RateLimitInfo
    if info.rate_limit_type is None:
        return "Near your limit"
    return f"Near your {info.rate_limit_type} limit"
```